**I've had `includeCoAuthoredBy: false` forever. I just added a custom `attribution.commit` in Claude Code, and now attribution text is back on my pull requests. Why?**

As soon as you set either `attribution.commit` or `attribution.pr`, Claude Code ignores the deprecated `includeCoAuthoredBy` setting. For whichever of the two you left unset, it uses its default text. You set `commit` but not `pr`, so your pull requests now get the default attribution. To remove it, give `pr` an empty string:

```json
{
  "attribution": {
    "commit": "Generated with AI\n\nCo-Authored-By: AI <ai@example.com>",
    "pr": ""
  }
}
```

The reverse holds too: setting only `pr` brings back the default commit text, even with `includeCoAuthoredBy` still `false`.